**I heard Managed Agents can be ZDR-eligible in some setups. Does that include multiagent sessions, and which endpoints are we talking about?**

Multiagent orchestration in Claude Managed Agents (beta) is not eligible for zero data retention (ZDR). What you heard about is the single exception: self-hosted Managed Agents under Legacy ZDR.

Sessions are stateful resources, so their transcripts persist until you delete them. If you want a transcript gone, deletion is a step you take yourself.

HIPAA has no comparable exception: Managed Agents is not eligible, and that status applies to all of its sub-features, multiagent orchestration included.

These data handling terms apply to three endpoints:

* `/v1/agents`
* `/v1/sessions`
* `/v1/environments`